**How do I move or turn off a recurring Claude Tag job?**

*"Hi all! We moved our standup later and now Claude's morning summary in Slack lands at an awkward time. We also don't need the Friday recap anymore. What do I do?"*

Just tell Claude in a message. In Claude Tag these recurring jobs are called routines, and rescheduling, pausing or stopping one takes two things: which routine you mean and what should change. For your two cases:

```text
@Claude move the standup summary to 10am Pacific
```

```text
@Claude disable the Friday rollup
```

Include the timezone when you give a new time, because schedules run in UTC. Anyone in the channel can make these changes.